**How an AWS KMS key appears in a Claude API external key config**

A KMS key ARN, an AWS region and an IAM role ARN identify an AWS key in the example response that the Claude API's Update External Key endpoint gives. They appear as `kms_arn`, `region` and `role_arn`, next to a `type` of `"aws"` that marks the provider. All four sit inside the `provider_config` field of the returned `ExternalKey` object.

```json
{
  "type": "aws",
  "kms_arn": "arn:aws:kms:us-east-1:111122223333:key/abcd1234-5678-90ab-cdef-000011112222",
  "region": "us-east-1",
  "role_arn": "arn:aws:iam::111122223333:role/anthropic-cmek"
}
```